Before surveying thirty old applications, an operations manager wants to know how many agents will start. In Portfolio mode of `modernize-assess`, from the code-modernization plugin for Claude Code, the answer is one survey agent per system when the Workflow tool is available. Claude is told to list the subdirectories first, because the workflow script has no filesystem access, and to tell the user the count: 30 systems means 30 agents.

```
ls -d <parent-dir>/*/ | xargs -n1 basename
```

It then calls the workflow by name:

```
Workflow({
  name: "code-modernization:modernize-portfolio-assess",
  args: { parentDir: "<parent-dir>", systems: ["<sub1>", "<sub2>", ...] }
})
```

If the tool does not know that name, Claude passes `scriptPath: "${CLAUDE_PLUGIN_ROOT}/workflows/portfolio-assess.js"` instead. Without the Workflow tool, Claude gathers the same row of metrics for each system itself.